An integration test in a property-management tool fails on one line: it asserts that a landlord's connection ID is the same before and after the app asks for an additional permission. The developer assumed the existing link would simply be extended.

The test's expectation is wrong. In Linked billing (beta) on Claude Platform, a customer approves an OAuth app so that Claude API requests can be billed to the customer's organization. When a connection has only the `billing:attribution` scope and the customer approves `billing:attribution offline_access`, nothing is upgraded in place. The code exchange that follows the approval ends the earlier connection, along with its OAuth tokens, and makes a new connection with a new ID.

The corrected test checks that the ID changed and that the app saved both the new connection ID and the new OAuth tokens over the old values.